Key Business Relationships, part of S&P Global's Investment Banking / M&A tear sheet, draws on S&P Capital IQ relationship data. The tear-sheet skill in anthropics/financial-services groups it into Customers (top 3-5 named clients), Suppliers (key vendors and technology providers), Partners (strategic alliances, distribution, JVs) and Competitors (key competitive names). Every entry carries the relationship type plus a parenthetical descriptor of its nature, as in "AWS — cloud infrastructure (primary hosting provider)". The skill's reference calls this content strategically valuable and says most competing tear sheets lack it.